Scope decides where an OpenTelemetry setting is written in the Anthropic TypeScript SDK. Choices about a whole client, namely its tracer provider, its `traces` settings, or turning tracing off with `false`, are made when the client is constructed. A value that belongs to a single request, such as a conversation ID, travels in that call's request options. Both levels use the same key name, `openTelemetry`.

```typescript
const tracedClient = new Anthropic({ openTelemetry: { tracerProvider: provider } });
const quietClient = new Anthropic({ openTelemetry: false });

const message = await tracedClient.messages.create(
  { model: "claude-opus-5-6", max_tokens: 1024, messages: [{ role: "user", content: "Hi" }] },
  { openTelemetry: { conversationId: "conv_7" } }, // this call only
);
```